Under `auto`, a permission policy that Claude Managed Agents gained on September 10, 2026, each agent tool call and each MCP tool call is evaluated by the server. The server then runs the call, denies it, or pauses for your approval. To see how a call was evaluated, read the `evaluation` field, which appears next to `evaluated_permission` on `agent.tool_use` and `agent.mcp_tool_use` events.